**How to check and report a suspected Anthropic stock scam**

Scammers regularly run fraudulent investment schemes that falsely promise access to prominent private technology companies, and offers of Anthropic shares can be part of such schemes. These steps follow Anthropic's guidance.

1. **Check before paying.** If you have not yet invested, Anthropic strongly encourages you to confirm the legitimacy of the offering in official regulatory databases. It also encourages you to obtain legal and financial advice from independent sources.

2. **Do not trust a certificate.** Fake stock certificates are sometimes issued to make a purported investment appear documented. Members of the general public do not receive stock certificates from Anthropic, so a person who gives you one is very likely engaged in fraud.

3. **Tell Anthropic.** If you have concerns about someone who claims to sell Anthropic stock or who markets access to Anthropic equity, email the reporting address given in Anthropic's Help Center article on unauthorized stock sales. Use it for this topic alone, because Anthropic monitors that inbox only for emails about stock inquiries.

4. **Consider contacting authorities.** If you believe a stock scam has targeted you, think about reaching your local law enforcement or your securities regulator.

5. **Use United States resources if they apply.** In the United States, suspected fraud can be reported to the Securities and Exchange Commission (SEC), and investor alerts are available to review on Investor.gov.

6. **Get professional advice before any decision.** Speak with a qualified financial advisor or attorney before making any investment decision. Anthropic's own guidance on stock scams is general information and is not legal or financial advice.